"window is not defined" is the message that marks SSR (server-side rendering) and Next.js errors in apps that embed Zoom's prebuilt video interface. A dynamic import inside a client component is the recommended remedy, so that the library loads only on the client. The library in question is the Zoom Video SDK UI Toolkit (Web), and the advice appears on the "Common Issues" page of the Zoom plugin for Claude in anthropics/knowledge-work-plugins.